# Questions and answers: writing and weighing tool schemas on the Claude API

**What does a custom tool need?** It needs a `name`, a `description` and an `input_schema`, gathered in one dict. The schema for a single text argument looks like `{"type": "object", "properties": {"claim_id": {"type": "string", "description": "Claim ID"}}, "required": ["claim_id"]}`. You collect the dicts in a list and pass the list as `tools`.

**Must every schema be typed out in full?** No. The Claude Cookbook's Cost Optimization guide (August 9, 2026) builds the tools of its insurance claims agent with a Python function, `_tool(name, description, params)`, that expands a short dict into the schema.

**When does that helper fit?** It fits when all arguments are strings and none is optional, because it assigns `"type": "string"` to each parameter and copies every parameter name into `required`. Even the `amount` argument of the agent's `approve_claim` tool is declared as a string described as "Payout in USD".

**How do I learn what my tools and prompt weigh before any real conversation?** Send them to `count_tokens` in the Anthropic Python SDK with a throwaway user message and read `.input_tokens`. The guide measures its static prefix, meaning system prompt plus tools, in this way. Below, `MODEL` and `SYSTEM_PROMPT` stand for your model ID and prompt text.

```python
import anthropic

client = anthropic.Anthropic()

def _tool(name, description, params):
    return {
        "name": name,
        "description": description,
        "input_schema": {
            "type": "object",
            "properties": {k: {"type": "string", "description": v} for k, v in params.items()},
            "required": list(params),
        },
    }

TOOLS = [
    _tool("deny_claim", "Record a DENY decision with an exclusion code.",
          {"claim_id": "Claim ID", "code": "Exclusion code"}),
]

print(client.messages.count_tokens(
    model=MODEL,
    system=SYSTEM_PROMPT,
    tools=TOOLS,
    messages=[{"role": "user", "content": "hi"}],
).input_tokens)
```